**The Seamless plugin for Claude: campaigns, lists and saved searches**

Seamless is a plugin in the Claude marketplace on claude.com, where it appears under the tagline "Find leads and automate outreach." Its listing says that Seamless.ai connects prospecting, outreach, and campaign management for B2B companies, meaning businesses that sell to other businesses. The listing sums up its pitch in one line: "Your entire sales pipeline, running inside Claude."

The listing names the tools that come with the plugin, and many of them concern campaigns. Six are named for the campaign as a whole: `create_campaign`, `clone_campaign`, `delete_campaign`, `add_contacts_to_campaign`, `execute_campaign_action` and `get_campaign_metrics`. Three more are named for campaign steps: `create_campaign_step`, `delete_campaign_step` and `execute_campaign_step_action`. Campaigns and campaign steps therefore each have their own create, delete and execute tools, while the clone, add-contacts and metrics names refer to the campaign itself.

A second group of names refers to lists, saved searches and companies. Lists are covered by `create_list`, `delete_list` and `get_lists`. Saved searches have a pair of tools, `create_saved_search` and `delete_saved_search`. The tool `get_my_companies` is listed alongside them.

Campaign management, one of the three activities that the Seamless listing says Seamless.ai connects, is reflected directly in the nine tool names that contain the word "campaign." The marketplace page offers an "Add to Claude" link for the plugin.